After her first automated loop in Claude Code produced a flawed result, a research programmer is deciding whether to give up on the method, blame the model or rewrite her instructions.

The Ralph Loop plugin's README states four principles that bear on her choice. "Iteration > Perfection" says not to aim for perfect on the first try and to let the loop refine the work. "Failures Are Data" holds that being "deterministically bad" means failures are predictable and informative, so they can be used to tune prompts. "Operator Skill Matters" says success depends on writing good prompts, not just on having a good model. "Persistence Wins" says to keep trying until success, since the loop handles retry logic automatically.

Following these principles, she would study how the run failed, adjust her prompt and start `/ralph-loop` again.